**The `forked-command-` prefix in Claude Code stream messages**

`forked-command-` is how the `parent_tool_use_id` value begins for a forked skill (a skill running in a subagent) that was started by passing `/<skill-name>` as the prompt to `claude -p`. No tool call starts such a run, so there is no tool call ID to carry. Its messages reach the `stream-json` output together and in order once the skill finishes. Code should match on the prefix only, because the name after it can differ from the one typed. These messages need Claude Code v2.1.287 or later.